# Interview questions for an engineer who will operate self-hosted Managed Agents

These questions test whether a candidate knows what a team takes on with `config.type: "self_hosted"` in Claude Managed Agents (beta), where tool execution moves from Anthropic's container to the team's own worker and sandbox.

**1. What becomes our job at the container level?**
A strong answer names lifecycle, hardening and networking: run as non-root, make the root filesystem read-only, drop capabilities, and set egress in the VPC or firewall. The best candidates add that `web_search` and `web_fetch` still run on Anthropic's servers, so each must be turned off or limited with `allowed_domains` / `blocked_domains`.

**2. How does our repository reach the sandbox?**
Anthropic mounts `file` and `github_repository` resources only for `cloud` environments. Listen for pointers passed in `sessions.create(metadata={...})`, with our orchestrator cloning or fetching ahead of dispatch.

**3. Our services are written in Rust. What runs the worker?**
`EnvironmentWorker` and the poller exist in Python, TypeScript and Go only, and are absent from Rust, C#, Java, PHP and Ruby. The choices are one of those three languages or the `ant` CLI.

**4. Does that answer hold on Claude Models on Google Cloud (Anthropic managed)?**
It does not. Neither `ant beta:worker` nor the SDK helpers support that platform. We would write a worker that calls the Environments Work endpoints directly and authenticates with Google Cloud credentials, because Console-generated environment keys don't work there.

**5. A colleague sees no memory store field while creating a deployment in the Console. Is something broken?**
Nothing is broken. For deployments aimed at a self-hosted environment the Console form omits memory stores, and the API or an SDK is the way to attach one.